**`claude_code_self_hosted_runner_sessions_failed_total` as a failure signal**

`claude_code_self_hosted_runner_sessions_failed_total` tracks failures in a Claude Code self-hosted environment (public beta on Team and Enterprise plans) on a best-effort basis. Real crashes after a session's child process spawns do increment it. Applying `rate()` is meaningful on runners that outlive their sessions, which means `--drain-grace-sec` above `0`. On a one-shot environment (`--capacity 1` with the default `--drain-grace-sec 0`), Prometheus scrapes rarely catch the increment before the runner exits, so any non-zero value that does appear is worth investigating.